**Accessing raw responses in the PHP SDK**

To access a raw response in the Anthropic PHP SDK, developers gained a dedicated class on 2026-01-30, named `BaseResponse`. The release that introduced it also separated services into normal and raw types, let setters accept arrays as well as model class instances, and supported idempotency headers. That release was version 0.5.0 of `anthropic-sdk-php`.